**Reading an RBAC role's name from PHP**

PHP code that reads `name` on a role-based access control (RBAC) role is using a field that Anthropic's PHP SDK deprecated on 2026-10-06 in version 0.55.0; the field introduced alongside that deprecation was `display_name`. The endpoints that read RBAC Roles changed again on 2026-11-16, when version 1.9.0 gave them error codes and `source`.